**Phone and web in Project settings > Notifications**

**Phone and web** is a setting in a Claude Code project's **Project settings > Notifications** at claude.ai/code. Setting it to **Only when I'm needed** is one fix to try when notifications about a thread's questions don't reach your phone. A thread is the session Claude runs for one task. Another fix is turning the Claude mobile app's **Projects** notification setting off and on again. Your phone also might not be notified while you're using the project on your computer, so switch to a different browser tab or app there. Projects are in public beta on Pro, Max, Ultra, Team, and Enterprise plans.